**Setting `NODE_EXTRA_CA_CERTS` fixed inference on our Macs, thanks! But `git` and `curl` in local Code sessions still throw certificate errors. Shouldn't they pick it up too?**

They don't. On macOS, `curl` and `git` commands in a local Code session of Claude Desktop on 3P (third-party inference) don't read `NODE_EXTRA_CA_CERTS`. Give them a separate PEM file, holding `/etc/ssl/cert.pem` followed by your private CA certificates, and point two variables at it in the `env` block of Claude Code managed settings:

```json
{
  "env": {
    "CURL_CA_BUNDLE": "/Library/Application Support/ClaudeCode/tools-ca.pem",
    "GIT_SSL_CAINFO": "/Library/Application Support/ClaudeCode/tools-ca.pem"
  },
  "parentSettingsBehavior": "merge"
}
```

Then quit and reopen Claude Desktop. New managed settings can replace Claude Desktop's policy, including the sandbox, so a device's first managed settings should include `parentSettingsBehavior`. Your existing settings should keep that key as it is.